Before adding a web research tool to Claude, an office manager at a small architecture firm wants to know exactly what it contains and which outside address it talks to. For the Keenable plugin, the Claude marketplace listing answers this under the heading "What's included." There are three items. The first is a connector named Keenable, which connects to api.keenable.ai. The other two are skills: keenable-deep-research, for multi-source web research that ends in a cited answer, and keenable-web, for searching and reading the web. The manager can note one address, api.keenable.ai, and two skill names in her inventory of the firm's tools.